Priya builds internal tools for a small consulting firm. Her colleagues want a web page where they can type a question, have it researched, and return later to earlier conversations listed down the side.

The Chat SDK × Claude Managed Agents quickstart, found at `managed-agents/chat-sdk` in the anthropics/claude-quickstarts GitHub repository, is that application: a research analyst in a browser chat with a sessions sidebar. It runs as a long-running Node server built on Hono. In the browser, `useChat` posts each message to `/api/chat`. The web adapter of Vercel's Chat SDK, a chat layer that owns the chat surface, receives the message in `onDirectMessage`. From there one Managed Agents session serves each conversation and does the research server-side.

```
browser (useChat) ──▶ POST /api/chat ──▶ onDirectMessage
```

Because it uses the web adapter, Priya has no chat platform to register with.